**Q: I assume building the dashboard was the hard, slow part of the IRC's Burkina Faso pilot with Claude. Correct?**

No, it was the opposite, according to Kristy Crabtree of the International Rescue Committee (IRC). She told Anthropic that the IRC really understood the problem Burkina Faso was having, and still spent a majority of its time defining that problem. That work took a lot more time than developing the dashboard. In her words, "The dashboard was the easiest part of that process." The dashboard in question was an offline HTML file for facility health data, made in a chat with Claude.